**I cleaned up my Claude artifacts and deleted the one behind my Android widget without opening the widget's page. Anything left to do?**

If the widget had a scheduled task, yes: delete that task under Scheduled as well. The "Delete widget" option in the menu on the widget's page usually removes the task along with the widget and its artifact. When you delete the artifact somewhere else, you should remove the task yourself. A widget's scheduled task keeps running until it's deleted, and each run counts toward your usage limits. This covers home screen widgets that Claude makes in the Claude app for Android, a beta feature on Pro, Max and Ultra plans.